**Q: My list of dreams in the Claude API is getting cluttered with old jobs. As I understand it, I can hide the ones that have ended. Is that right?**

Yes. The beta Dreams API has an archive endpoint for that purpose:

```
POST /v1/dreams/{dream_id}/archive
```

Archiving hides a `completed`, `failed`, or `canceled` dream from the default list of dreams, which is the list returned by `GET /v1/dreams`. Those three statuses are the final ones for a dream, the asynchronous job that uses past sessions to produce a reorganized version of a memory store. A dream that is still `pending` or `running` is stopped with a different endpoint, `POST /v1/dreams/{dream_id}/cancel`.